A Claude Code MCP tool hook (`"type": "mcp_tool"`) calls a tool on an MCP server when its event fires, and the tool's result can carry a decision back. For that result to block an action or add context for Claude, the tool has to return a single text content item. That item must contain only a hook JSON output object, with nothing else in the text.